# Worked example: a dark theme with noise and a three-note chime

This JavaScript Claude Code mod (a plugin whose code registers hooks) sets dark mode in the Claude Desktop app's Code tab, plays soft noise in the background, and rings three bell notes when Claude finishes a turn. The `sound` attribute of `$.theme.set` needs Claude Code v2.1.329 or later in the Code tab. Nothing plays in the terminal, the VS Code extension or the mobile app.

```javascript
const look = { overrideColorScheme: 'dark' }

const sound = {
  ambience: {
    layers: [{ wave: 'brown', drone: true, gain: 0.2 }],
  },
  cues: {
    done: {
      layers: [{ wave: 'bell', notes: ['C5', 'E5', 'G5'], step: 0.15, gain: 0.3 }],
    },
  },
}

export function register(on) {
  on('session.start', async ($, e, next) => {
    try {
      await $.theme.set({ ...look, sound })
    } catch (error) {
      $.ui.log(error.message)
      await $.theme.set(look)
    }
    return next(e)
  })
}
```

`ambience` holds the background sound and `cues` holds the event sounds. The `catch` block matters because a refused call sets nothing at all. Without the second call, a rejected `sound` would cost the user dark mode too.

To hear it:

1. Save the mod's directory under `~/.claude/skills/` so that it loads when a session starts.
2. Send a first message in the Code tab to start a local session.
3. Find the speaker button in the session's title bar. If it is crossed out, select it. The three notes play once as confirmation, the noise fades in, and the icon turns blue.
4. Send another message, and the notes play when Claude finishes.

The menu beside the speaker button adjusts the volume or turns off the noise.